**My understanding is that `/commit-push-pr` asks Claude to do everything in one go, with no chat between steps. Is that correct?**

That's correct. The last numbered instruction in the command file, part of Anthropic's commit-commands plugin, reads:

> You have the capability to call multiple tools in a single response. You MUST do all of the above in a single message. Do not use any other tools or do anything else. Do not send any other text or messages besides these tool calls.

"All of the above" refers to the four steps listed before it: creating a branch if on main, making a single commit, pushing the branch to origin, and opening a pull request with `gh pr create`. The instruction asks for one message made up only of those tool calls, with no commentary and no extra actions.